**Q: I'd love to avoid hand-editing JSON. Can I add the built-in GitHub connector to Claude Desktop by clicking through a screen, and check that it works?**

Yes, use the in-app configuration window of Claude Desktop on third-party inference:

1. Open **Connectors** and select **Add server**.
2. Choose **GitHub** under **Built-in servers**.
3. Enter the client ID, if you registered an app. Versions before 20.10192.0 require one.
4. Select **Test this connection** to verify that the bundled server starts and lists its tools.
5. Select **Save Changes**.

The form offers fields for the client ID, GitHub Enterprise Server URL, toolsets and read-only. It has no field for `scope`, the OAuth scopes requested at sign-in. If you need a non-default set, put `scope` in through exported JSON or your device-management tool.